A marketing analyst linked her work email and files to Claude for a campaign review. The review is over, and she wants Claude's access to end without filing a ticket with IT.

She can do that herself, because access given to the Microsoft 365 connector for Claude is revocable. Any member can open Customize > Connectors in Claude and disconnect their own Microsoft 365 integration.

A second, broader control exists on Team and Enterprise plans. If the company decides to stop using the integration altogether, an Owner goes to Organization settings > Connectors and removes the connector for the entire organization. The two locations serve different scopes: Customize > Connectors is where an individual ends a personal connection, while Organization settings > Connectors is where a Team or Enterprise Owner withdraws it for everyone.